**Q: Upload succeeded. How do I confirm members are really getting the new plugin version?**

A successful upload to the Claude Enterprise Plugins API doesn't establish that, because a version can be stored without being served. Keep the `id` from the create-version response, read the plugin, and compare that ID with the plugin's `served_version_id`. With the Anthropic Python SDK:

```python
client = anthropic.Anthropic()

uploaded_id = "pluginver_01Jd5sK2nQ8wE4rT6yU1iO3p"  # id from the create-version response
plugin = client.organization.plugins.retrieve("plugin_01Hq3vX8kZcN2mB7pR4tY9wL")

print(plugin.served_version_id == uploaded_id)
```

Matching IDs mean your upload is the served version. A mismatch is expected on a pinned plugin, where new uploads wait until someone chooses them. Reading the plugin requires the `read:plugins` scope.